To get a prototype running quickly, the developer of a woodworking project planner gave its backend the most powerful Claude permission available. The backend only sends prompts, checks their length in tokens, uploads plan files, and submits batches.

On Claude Models on Google Cloud (Anthropic managed), the IAM role `roles/claude.user` (Claude User) covers all of that. It allows sending messages, counting tokens, and managing batches, files, skills and Claude Managed Agents resources, plus everything the read-only `roles/claude.viewer` allows. Grant it on the project to the app's service account:

```bash
gcloud projects add-iam-policy-binding my-project-id \
  --member="serviceAccount:my-app@my-project-id.iam.gserviceaccount.com" \
  --role="roles/claude.user"
```

Substitute the real project ID and service account address. What `roles/claude.admin` adds is the permissions checked on the Anthropic organization and entry to the Claude Console, and the planner's backend uses neither. A new grant can take a moment to apply.